**Troubleshooting: A Workspace Is Missing from an `ids[]` Lookup on Claude Platform on AWS**

**Symptom.** You call List Workspaces (`GET /v1/organizations/workspaces`, beta organization API) with the `ids[]` filter, and the `data` array holds fewer Workspaces than the IDs you sent.

**First, confirm the request shape.** On Claude Platform on AWS, the call is signed with SigV4 and sent to a regional host. Compare yours with this baseline, which has no filters:

```bash
curl https://aws-external-anthropic.$AWS_REGION.api.aws/v1/organizations/workspaces \
    -H 'anthropic-version: 2026-10-21' \
    --aws-sigv4 "aws:amz:$AWS_REGION:aws-external-anthropic" \
    --user "$AWS_ACCESS_KEY_ID:$AWS_SECRET_ACCESS_KEY" \
    -H "x-amz-security-token: $AWS_SESSION_TOKEN" \
    -H "anthropic-workspace-id: $ANTHROPIC_AWS_WORKSPACE_ID"
```

The region appears twice, once in the host name and once in the signing string.

**Cause 1: the Workspace is archived.** The `include_archived` flag still applies when `ids[]` is present, and its default is `false`. Add `include_archived=true`.

**Cause 2: the ID belongs to the default Workspace.** The organization's default Workspace is governed by `include_default`, which also defaults to `false` and also applies alongside `ids[]`. Add `include_default=true`.

**Cause 3: the caller can't list that Workspace.** The endpoint leaves such IDs out of the results. If an ID is still absent after both flags are set and all pages are read, consider this cause.

**Cause 4: the Workspace is on a later page.** The default `limit` is `20`, so a lookup of 60 IDs can span several pages. Check `has_more`, or raise `limit`, which accepts `1` to `1000`.

**Related limit.** The `ids[]` filter takes at most 100 IDs, so longer lists have to be divided among several requests.